Zoho Payroll is a connector listed on Claude's marketplace, at claude.com/marketplace/plugins/zohopayroll, where it can be added to Claude. Its listing describes it as the Zoho Payroll MCP Server and says that it lets AI assistants manage payroll operations, payroll processing and employee compensation. The listing states that this work is done using natural language.